A credentialing manager at an insurer keeps her own list of barred providers and asks whether those entries will turn up as evidence next to the federal lists. In the fraud-detection skill of Anthropic's anthropics/healthcare repository, they do.

The `leie` and `revoked_providers` tables are keyed by NPI, the provider identifier. The payer's own exclusion and credentialing rows sit in the `*_overlay` tables of `corpus.duckdb`, and they are merged onto `ctx.leie` and `ctx.revoked` at `buildContext()` time.

`source-row.js` pulls rows for detectors D3 and D10 from these overlay-merged Maps, not from the public `reference.duckdb`. Payer-supplied rows therefore resolve alongside the OIG and CMS lists.

Code-keyed tables work differently. The mue, ptp, pfs, aoc and coverage tables use real HCPCS/ICD-10 codes and pull straight from DuckDB.